**Sorting a departing member's keys into two piles**

When you offboard someone from an organization on Claude Platform, some API keys end on their own and others stay usable. The first pile holds the person's personal keys, along with any key they created in the Claude Code workspace. The second holds workspace API keys outside the Claude Code workspace, and keys for service accounts (non-human identities), which stop working if the service account itself is archived but not because their creator left. The property that puts a key in one pile or the other is its key type.